**Will Claude Code usage get mixed in with our production API traffic?**

*Several engineers want to sign in to Claude Code using their Claude Console accounts. I'm nervous about their usage being tangled up with the customer-facing app in our reports and rate limits.*

Claude Platform has a dedicated place for it, the Claude Code workspace, which isolates Claude Code's API keys, usage, and rate limits from your other workloads. You don't build it yourself: Anthropic creates it automatically the first time a member of your organization signs in to Claude Code with their Console account, and adds that member to it. Later members who sign in are added the same way. Admins can also cap Claude Code's share of the organization's limits under Rate limits in the Claude Console.